**vidiq-mcp-specialist**

`vidiq-mcp-specialist` is included in the vidIQ plugin in the Claude plugin marketplace. It researches creator opportunities and channel performance with vidIQ MCP, the connection that the plugin's `vidiq-get-started` component sets up. Beyond research, it routes requests to the right workflow. It also handles media jobs and account changes, with the condition that the account changes are authorized.